Yuki is training to become a patent attorney, and most of her study time goes to legal rules and technical standards, with little spent hunting for individual patents. She wonders whether a patent add-on for Claude has anything aimed at that side of the field.

The Solve Intelligence plugin for Claude does. Of the nine tools on its Claude marketplace listing, four are named for patent law and standards:

```
list_patent_law_and_standards
read_patent_law_and_standard
search_patent_law_and_standards
grep_patent_law_and_standards
```

The four names differ mainly in their opening verb: list, read, search and grep. The listing also says that users can search legal texts, case law and SEP technical standards, and can ask Claude to conduct legal research and map claims to standards. Yuki can select "Add to Claude" on the Solve Intelligence listing and then bring her legal research questions to Claude.